**Our team is on Sonnet 5. Do we need Opus for Claude to operate websites?**

*We'd like an agent that clicks through our staging site, and I'm new to how this gets deployed.*

Claude Sonnet 5 is enough to use the browser use tool. On the Claude API it runs on Claude Opus 4.8 and later, Sonnet 5 and later, Haiku 5.5, and Fable and Mythos models.

For deployment, keep in mind that it is a client-side tool. Your application runs the browser, Claude asks for actions such as navigating or clicking, and your side carries them out. One limit affects the architecture: browser use isn't available in Managed Agents, so the staging-site agent can't be built on that product with this tool.